**Q: I assumed Claude Code treats whatever comes after `bash -c` as an opaque string. So a delete in there would slip past the safety check, right?**

That assumption is wrong. Claude Code's critical-path check, which protects directories such as the filesystem root, your home directory, and your working directory from `rm` and `rmdir`, reads inline scripts too. An inline script is one passed with `-c` to `sh`, `bash`, `zsh`, or a similar POSIX shell:

```bash
bash -c 'rm -rf ~'
```

There is one exception to know about. Outside plan mode, and outside auto mode from Claude Code v2.1.345, the sandbox's auto-allow mode can approve some removals that the check recognizes inside inline scripts, with no prompt.